When a Claude Code background session's worktree directory sits outside every git repository, or is managed by a `WorktreeCreate` hook, files can remain in it at deletion time. The worktree is the separate directory where the session made its edits. Before clearing that directory, copy anything you want to keep somewhere else. The `claude rm` command signals this situation by printing the following message:

```text
files that weren't checked against a repository
```